**Glossary for the MCP tunnel Docker Compose stack**

These terms appear when you deploy MCP tunnels on Claude Platform (research preview) with Docker Compose.

**Digest pinning.** The compose file names each image by SHA-256 digest. The two images are `cloudflare/cloudflared` and `us-docker.pkg.dev/anthropic-public-registry/images/mcp-proxy`.

**Extension file.** In the manual install, `data/tls.ext` lists the server certificate's extensions and is passed to `openssl x509 -req` as `-extfile data/tls.ext`. It is used in place of `-copy_extensions`, an option limited to OpenSSL 3.0+, so signing still works on OpenSSL 1.1.x.

**Hardened container.** The `cloudflared` and `mcp-proxy` services run as `65532:65532` with `read_only: true`, `no-new-privileges:true` and `cap_drop: ALL`.

**Inner TLS.** This handshake happens inside the WebSocket stream. The proxy's port `:8080` itself carries plain WebSocket. Anthropic checks the inner handshake against the certificate authority (CA) registered in the Claude Console.

**Read-only mounts.** The proxy receives its config through `./config/mcp-proxy.yaml:/etc/mcp-gateway/config.yaml:ro` and its certificate directory through `./data:/data:ro`.

**SAN.** The Subject Alternative Name is a field of the server certificate, and it must contain `*.<tunnel-domain>`.

**Shared network namespace.** Setting `network_mode: "service:mcp-proxy"` on the `cloudflared` service makes it use the proxy's network namespace. As a result, `localhost:8080` inside the cloudflared container leads to the proxy.

**`TUNNEL_TOKEN`.** This environment variable holds the tunnel token, and the compose file passes it to `cloudflared`.